For opening URLs in a Zoom Virtual Agent integration, the preferred options are DOM links or `window.open`. That preference comes from the "Drift Check" step of the Virtual Agent 5-Minute Runbook, which the partner-built Zoom plugin includes in the anthropics/knowledge-work-plugins repository on GitHub. The path these options are preferred over, and which the runbook says to treat as legacy/deprecated, is the `openURL` command path.